**Self-test: when do Claude plan API credits arrive, shrink, or stop?**

Claude Max, Ultra, and Team plans deposit monthly Claude API credits in a linked Claude Console organization. Each exercise below concerns timing.

**1. A web subscriber upgrades from Max to Ultra halfway through a cycle. Must she wait for renewal to get more credits?**
No. Prorated API credits are issued right away, and each billing cycle after that brings $200 USD.

**2. Her colleague makes the same upgrade but subscribes through Google Play. What differs?**
His $200 USD credit arrives later. It reaches him no later than his next renewal.

**3. A Team owner removes two Premium seats today. When can the pooled credit fall?**
It can fall after the plan renews. Removed seats remain on the plan until renewal, and the monthly credit might be lower from then on.

**4. A Max subscriber receives a refund with $60 USD of included credits unspent. Are they gone?**
They stay usable until they expire. A cancellation or a downgrade to an ineligible plan is treated the same way. In all three cases, no new credits arrive once the plan has ended.

**5. A plan renews on the 9th. On which day does the organization's monthly spend cap reset?**
It resets on the 1st. Spend caps follow the calendar month, while the credits follow the billing cycle. On an annual plan the credits refresh monthly, and the cap still resets on the first of each calendar month.